**Rolling out and verifying simulator tools under a required sandbox**

To get Claude building and running apps in the iOS Simulator pane (public beta, Claude Code Desktop on macOS) while the sandbox stays mandatory on Claude Desktop v5.1231.0 or later, add one key beside the `sandbox` object in `managed-settings.json`:

```json
{
  "sandbox": {
    "enabled": true,
    "allowUnsandboxedCommands": false
  },
  "allowMobileSimulatorToolsOutsideSandbox": true
}
```

Managed settings reload when each user quits Claude Desktop and opens it again. As a test, have a developer open the pane and request a build and run. Remember that with `allowMobileSimulatorToolsOutsideSandbox` on, build scripts and apps launched by the simulator tools are not sandboxed on the Mac.